**JDK 17, `java` and `gradle` for the Kotlin MCP weather server**

JDK 17 or higher is the system requirement for building the Kotlin weather server in the Model Context Protocol (MCP) quickstart. Both `java` and `gradle` must be installed before the project is created, and `java` can be downloaded from the official Oracle JDK website. This command verifies the Java installation:

```bash
java --version
```